Stage managers at a music festival receive equipment lists from bands' websites, and a developer wants to save them a step. His plan is that whenever the browsing agent finishes a download, the app opens the file and feeds its contents straight back to Claude for a summary.

The agent is built on the browser toolset, a beta feature of the Anthropic Python and TypeScript SDKs, and that automatic step goes against how its downloads should be handled. A downloaded file should not be read into the conversation, or run, until a person decides to do so.

The workable flow adds a pause. Files wait in the download directory, out of reach of any shell or file tool Claude can call. A stage manager looks over what arrived and picks the files to summarize, and only then does the app pass their contents along.